Being allowed to share a Claude Code session does not show that the session is free of sensitive material. Server-side blocking applies only in some cases, and a cloud or Remote Control session that passes can still include, for example, a token in command output. If a review finds content that recipients shouldn't read, the session's visibility should stay on **Private**.